**Is there anything in Anthropic's plugin repositories that shows how to manage a Zoom meeting from creation to deletion through the API?**

Yes. The GitHub repository anthropics/knowledge-work-plugins contains the Zoom plugin, a partner-built Claude plugin for planning, building and debugging Zoom integrations. Its rest-api skill includes an example file titled "Meeting Lifecycle - Complete CRUD with Webhook Integration", found at `partner-built/zoom-plugin/skills/rest-api/examples/meeting-lifecycle.md`. The file offers working examples for the full life of a meeting, in the order Create → Update → Start → End → Delete, together with webhook event integration. The examples come as curl commands and as Node.js functions such as `createMeeting`, `updateMeeting` and `getMeeting`.